**Questions about `PreToolUse` hooks on Claude Code subagents**

*How does a hook script stop a tool call?*
It exits with code 2. Text that the script writes to stderr is returned to Claude as the error message. A script that exits with code 0 does not block the call.

*What does the `db-reader` example block?*
`db-reader` is a Claude Code subagent with Bash access for database queries. Its script, `validate-readonly-query.sh`, stores the Bash command in `COMMAND` and tests it like this:

```bash
if echo "$COMMAND" | grep -iE '\b(INSERT|UPDATE|DELETE|DROP|CREATE|ALTER|TRUNCATE|REPLACE|MERGE)\b' > /dev/null; then
  echo "Blocked: Write operations not allowed. Use SELECT queries only." >&2
  exit 2
fi
exit 0
```

A command containing `drop table` is blocked even in lowercase, because case is ignored. A column called `created_at` does not trigger the CREATE check, because only whole words match.

*Does that make the database safe from writes?*
No. Writes that avoid all nine keywords are allowed through. Use a read-only database user for the connection.

*Is there a required folder for the script?*
There is none. Put it wherever you like inside the project, and make the hook's `command` field give the same path. In `db-reader`, that value is `"./scripts/validate-readonly-query.sh"`.

*Does the script need extra setup?*
For macOS and Linux, mark it executable with `chmod +x ./scripts/validate-readonly-query.sh`. For Windows, the script is written in PowerShell and the hook entry gains `shell: powershell`.

*What runs Claude Code from automation?*
The Agent SDK runs Claude Code programmatically, which serves CI/CD and other automation.